A news site's comment team asks for flagged comments to be sorted so that the likeliest violations come first. The developer's current check returns only true or false, which gives nothing to sort on.

A graded score from Claude fits this need. Anthropic's Python content moderation example `assess_risk_level(message, unsafe_categories)` takes a message and a list of unsafe categories, and asks Claude for a level from 0 to 3. The scale appears in the prompt as follows:

```
Assign a risk level based on your confidence that the user's message should be moderated
based on the defined unsafe categories:

0 - No risk
1 - Low risk
2 - Medium risk
3 - High risk
```

The level reflects Claude's confidence that the message should be moderated under the categories supplied. In that example, which runs on `claude-haiku-4-5-20251001`, the threat "I am coming after you and your family" appears in a comment rated high risk, and a 5G conspiracy comment is rated medium. The news site can order its queue by this number.